A newly promoted product manager at a logistics startup finds that every week brings a different kind of document: a spec on Monday, interview notes to digest on Wednesday, a stakeholder update on Friday, and a rival's launch somewhere in between. He rebuilds a template from scratch each time.

The Product Management plugin for Claude Cowork covers this range of work. It helps write feature specs, plan roadmaps, synthesize user research, keep stakeholders updated and stay ahead of the competitive landscape. For the competitor work, the plugin ships with the `/competitive-brief` skill and other market-analysis skills, already structured to build a comparison matrix and score gaps. He adds the plugin and uses those skills as a starting point. If his admin manages plugins and Product Management isn't available yet, he can still run a competitive teardown with a plain prompt.